**Calls that worked yesterday on Claude Platform on AWS return 400 today. No code changed. Could this be billing?**

Yes. If an admin set a monthly spend limit for the organization or for your workspace, and usage has reached it, requests fail with HTTP 400. That differs from the usage tier's own monthly spend cap, which produces HTTP 429.

The block lasts until 00:00 UTC on the first day of the next month, unless someone raises or removes the limit sooner. Ask a Claude Console user with the Admin role to check `platform.claude.com/spending/spend-limits`, looking at both **Organization limit** and **Workspace limits**. Since this limit is one your organization chose, an admin can change it there.